# Specification: a Python pre-flight check for Claude `thinking` objects

This check inspects the `thinking` field of a Claude Messages API request (`create.thinking` on `messages/create`) before it is sent.

**Rule 1: known type.** Four values exist. `"adaptive"` leaves whether and how much to think to Claude. `"enabled"` is deprecated extended thinking against a token budget. `"disabled"` means no thinking. `"between_tools"` means no up-front thinking, with progress updates returned with text.

**Rule 2: companion fields.** Each type permits its own set, and `"enabled"` is incomplete without `budget_tokens`. A `display` value beside `"disabled"` or `"between_tools"` draws a 400 error.

**Rule 3: betas.** `block_binding`, part of preserved thinking, needs a beta, as do two `display` values. `"summarized"` and `"omitted"` need no beta header.

```python
ALLOWED = {
    "adaptive": {"display", "block_binding"},
    "enabled": {"budget_tokens", "display", "block_binding"},
    "disabled": set(),
    "between_tools": set(),
}
DISPLAY_BETA = {
    "updates": "thinking-display-updates-2026-08-18",
    "titles": "thinking-display-titles-2026-12-01",
}

def required_betas(thinking):
    kind = thinking["type"]
    extra = set(thinking) - {"type"} - ALLOWED[kind]
    if extra:
        raise ValueError(f"{kind} does not take {extra}")
    if kind == "enabled" and "budget_tokens" not in thinking:
        raise ValueError("enabled requires budget_tokens")
    betas = []
    if thinking.get("display") in DISPLAY_BETA:
        betas.append(DISPLAY_BETA[thinking["display"]])
    if "block_binding" in thinking:
        betas.append("thinking-binding-controls-2026-08-01")
    return betas
```

**Out of scope: model support.** The function validates shape alone. Whether a given model accepts a type is available from the Models API under `capabilities.thinking.types`, where each key is read by itself instead of being inferred from its neighbors.

**Known gap.** Passing both checks does not guarantee acceptance. A supported type may be refused for a separate reason such as effort level. Claude Opus 5, for example, supports `"disabled"` yet returns a 400 error for it at `xhigh` or `max` effort.